"Creating Learning Materials" is the Lesson 4 exercise in Claude Academy's AI Fluency for Educators course, with an estimated time of 50 minutes. It begins by carrying context forward in one of two ways. Educators can continue their course (re)design conversation from lesson 2, or they can output a summary of that conversation and use it as input for a new one. They can also share the course's video transcripts with their AI partner.